# Decision guide: can a new key go to devices running an older Claude Desktop?

The safe order is always to update Claude Desktop on a device first and add the new managed key afterward. When a fleet runs mixed versions, the cost of reversing that order depends on the platform and on what else the managed source holds.

**Is the device on Windows?** Look at the machine policy (`HKLM`).

- If every key in it is unknown to the installed version, Claude Desktop turns off the settings that come from the in-app configuration window, the Enterprise Admin Console, or a bootstrap server. The connection is among them.
- If at least one key is recognized, the unknown key is ignored.

**Is the device on Linux?** Look at `/etc/claude-desktop/managed-settings.json`.

- If the unknown key stands alone, or sits beside only app-behavior keys (update, restart, and proxy keys, for example), those same settings turn off, connection included. A recognized app-behavior key does not protect the device as a recognized key does on Windows.
- If the file also sets a connection, the file still applies, with two consequences. A device that uses the Enterprise Admin Console returns to the file's settings at its next launch. Features that require Claude Desktop to read every key in the file, such as automatic deletion of idle sessions, can stay off.

**Is the device on macOS?** The installed version does not see the unknown key and keeps its settings. The profile still counts as a profile, so it changes device behavior in the usual ways; for example, an unset `remoteFileDownloads` means `limited` for downloads from an SSH host.